Speed takes priority over price in Anthropic's StockPilot inventory workshop once a stockout would come before delivery. SKU-0057 illustrates it: 38 units on hand divided by 18.2 average daily sales gives 2.1 days of cover, while the lead time is 7 days. Because `on_hand / avg_daily_sales < lead_time_days`, the instruction to Claude is to choose the supplier with the shortest lead time, cheapest or not, and mark the purchase order "expedited". This is the fourth decision rule, labeled "Expedite?", in the reorder-policy skill.